Does relabeling a claude.ai project move its earlier spend to the new code? It doesn't, because what matters is the label in place at the moment of use. Should Contract review go from `team` `legal` to `team` `people`, everything used while it was marked `legal` is still counted under `legal`. This timing rule governs how Claude Enterprise reports attribute usage to project tag values, which are part of the beta project tags feature.